# Design note: Claude Code-only components in a cross-app plugin

**Context.** The `expense-reports` plugin will be used in Claude Code, in claude.ai chat, and in Cowork. A plugin packages skills, MCP connectors, commands, and agents in one folder, and Claude Code supports further component types that the other two apps skip.

**What Claude Code adds.** Its extra components include language servers, executables in `bin/`, per-user configuration prompts, output styles, and dependencies between plugins. Shipping most of these is safe for other users, because claude.ai and Cowork still install the plugin and leave those parts unused. One item breaks that pattern: with a top-level `bin/` directory present, neither claude.ai nor Cowork installs the plugin.

**Decision.** The plugin ships without a top-level `bin/` directory. An output style is included for Claude Code users, and the core workflow lives in a skill, since skills load on every surface.

**Testing consequences.** Not every app loads every component, so a pass on one surface doesn't cover the others, and the plugin is tested on all three. The Claude Code check runs from the working copy:

```
claude --plugin-dir ./expense-reports
```

That session should list the skill with its plugin prefix, `/expense-reports:file-expense`, and `/mcp` reports whether the bundled MCP server is connected.

**Quality measurement.** A successful load proves only that the parts appear. Whether the skill makes Claude's output better is a separate question, answered by writing eval cases and running this command in Claude Code:

```
claude plugin eval
```

It grades the results and sets them against a run made without the plugin.